Marcus received two long identifiers by email from the Entra team and typed them into his agency's settings. Now the procurement staff who try to link their Microsoft accounts to Claude Desktop are turned away with `AADSTS700016`.

At sign-in to the Microsoft 365 connector in Claude for Government, that Entra error means the **Client ID** or **Tenant ID** on the Config page does not match an application in the selected **Azure cloud**.

Marcus makes two checks. He compares both IDs on the **Microsoft 365** card with the application's Overview page in Microsoft Entra. Then he confirms that **Azure cloud** matches the cloud where the application was registered. Microsoft 365 GCC uses the commercial Entra service and keeps **Commercial**, while GCC High and DoD tenants register in the Azure Government cloud and need the matching value.